**Headers of Archive Session Thread**

The Claude API's beta Archive Session Thread endpoint, `POST /v1/sessions/{session_id}/threads/{thread_id}/archive`, archives a thread of a Managed Agents session and lists three header parameters, all optional. `anthropic-version` is a string, `anthropic-beta` is an array of beta names, and `anthropic-workspace-id` is a string. This curl request sets the first two:

```bash
curl https://api.anthropic.com/v1/sessions/$SESSION_ID/threads/$THREAD_ID/archive \
    -X POST \
    -H 'Content-Length: 0' \
    -H 'anthropic-version: 2026-10-21' \
    -H 'anthropic-beta: managed-agents-2026-04-01' \
    -H "Authorization: Bearer $ANTHROPIC_API_KEY"
```